A developer building a recipe app asks Claude to return each recipe as JSON, then runs a pile of regular expressions to strip stray sentences and repair missing keys before the mobile client can read it. The prompt says "reply only in JSON" three times, and the cleanup code keeps growing.

The Claude API has a feature for this called structured outputs. The developer writes a JSON schema, which is a description of the fields and types that the answer must have, and sends it along with the request. Claude's response then follows that schema. The shape of the recipe is stated once, as part of the API call, instead of being pleaded for in the prompt. In the Anthropic Python SDK, the schema can be a Pydantic class passed as `output_format` to `client.messages.parse()`.